**Q: Someone told me Anthropic can bill us directly for the Claude usage inside OpenArt. Did I understand that correctly?**

You did, with one condition. OpenArt supports a feature called linked billing, which is in beta. It applies if Anthropic bills your Claude Platform organization directly. When that is the case, you can link the organization in OpenArt, and Anthropic then bills you for the Claude usage that happens in OpenArt. The arrangement covers Claude usage, and any subscription that OpenArt charges is billed separately.